**Do I have to set up a bucket for Safety Cases on Claude Platform?**

*I heard it's optional. We send messages with user profiles, if that matters.*

It does matter. In the Enterprise Frontier Safeguards beta, a workspace that sends messages with a user profile needs a Case bucket. That's a bucket in your own cloud account where Anthropic writes readable Safety Cases and Transcripts. If the workspace has none, you get no Safety Cases for the messages sent with a user profile.

What you heard holds for the remaining situations: on Claude Platform, a Case bucket is otherwise optional. Don't assume the same for other platforms without checking. For your workspace, select the bucket under **Safety Case and Transcript storage** in the Claude Console.